`user_profile_id` and `tags` are read-only attributes of each Workspace that the Anthropic Terraform provider's `anthropic_beta_workspaces` data source returns. `user_profile_id` is a string holding the ID of the user profile attached to the Workspace, or null if it has none. Every inference request through a Workspace that has a user profile must name that profile. `tags` is a map of user-defined string key-value pairs, and its keys may not begin with `anthropic`.